**Claude-powered features in Tines**

Tines, a workflow automation platform for security and IT teams, integrated Claude into three features, according to Anthropic's case study. Automatic Transform Mode is powered by Claude Haiku and handles data transformations. Workbench, an AI copilot, runs on Claude Sonnet. Agents, which enables agentic workflows, also runs on Claude Sonnet. The case study identifies these models by the names Haiku and Sonnet, without version numbers.